**Upgrading name-only moderation code so that Claude sees definitions (Python)**

A moderation function for the Claude API that joins plain category names can be converted with a small change. Swap the collection of names for a dictionary of name-to-definition pairs and alter the join:

```python
# Names only
unsafe_category_str = "\n".join(unsafe_categories)

# Names with definitions
unsafe_category_str = "\n".join(
    f"{category}: {definition}"
    for category, definition in unsafe_category_definitions.items()
)
```

The resulting string belongs inside `<categories>` tags in the prompt, and the user's text belongs inside `<message>` tags. With this edit, both the labels and their meanings reach Claude. Anthropic's `moderate_message` function becomes `moderate_message_with_definitions` through this replacement.